**How can I move the files where the MCP Inspector saves OAuth state and secrets? And can I relocate only the OAuth one?**

Two environment variables handle this. `MCP_STORAGE_DIR` sets the storage directory, relocating both the OAuth state file (`<dir>/oauth.json`) and the secrets file (`<dir>/secrets.json`). The web client, CLI, TUI and `mcpdo` (the package's separate, experimental connection client) all read it.

To move just the OAuth state file, set `MCP_INSPECTOR_OAUTH_STATE_PATH`, a per-file override that takes precedence over `MCP_STORAGE_DIR`:

```bash
export MCP_STORAGE_DIR=/tmp/inspector
export MCP_INSPECTOR_OAUTH_STATE_PATH=/tmp/project-oauth.json
mcp-inspector --tui
```

In that TUI session, secrets use `/tmp/inspector/secrets.json` and OAuth state uses `/tmp/project-oauth.json`. The per-file override is read by the CLI, TUI and `mcpdo` only, not by the web client.